**Q: I've been bitten before by APIs where an update overwrites everything. With the Claude API's beta project tags endpoint, I'm assuming I have to resend every existing tag whenever I change one, or the rest get wiped. Is that right?**

No, resending everything isn't necessary. The beta Update Project Tags endpoint in the Claude API merges your changes into the tags the project already has:

```
POST /v1/organizations/apps/projects/{claude_project_id}/tags
```

A request can set tags or remove them, and any key you leave unnamed keeps its current value. If you change one tag on a project that has several, the others stay as they were. It also follows that omitting a key from the request is not a way to delete that tag, since unnamed keys are preserved.